Whichever regulatory pathway a medical device follows, its research in Anthropic's clinical-trial-protocol skill includes a judgment of Significant Risk (SR) versus Non-Significant Risk (NSR). The regulation used for that judgment is 21 CFR 812.3(m). Claude is told to write down the reasoning, name the particular criteria of that regulation that apply, and add an analysis of precedent. The result stays preliminary, since the skill does not give official FDA determinations. This assessment appears in the anthropics/healthcare repository as Step 2A.4, IDE (Investigational Device Exemption) Risk Determination.